Every `import com.anthropic...` line is red in the project for a community garden's planting-calendar bot. The volunteer copied sample Java code for calling Claude, but the Gradle build has no library that provides those packages. The missing piece is the Anthropic Java SDK, and Gradle needs a single line for it:

```groovy
implementation("com.anthropic:anthropic-java:3.24.0")
```

The coordinate has three parts: the group `com.anthropic`, the artifact `anthropic-java` and the version `3.24.0`. With the dependency in place, imports such as `com.anthropic.client.AnthropicClient`, `com.anthropic.client.okhttp.AnthropicOkHttpClient` and `com.anthropic.models.messages.MessageCreateParams` have a library behind them. A project that calls Claude through a cloud platform also adds that platform's artifact, for example `anthropic-java-vertex`, at the same version as `anthropic-java`.